**Q: What will the Claude for Manufacturing onboarding ask me about shifts and time?**

That is group 4 of the plugin's onboarding interview, called time configuration, with the details kept in its own file, `time-config.md`. It covers five settings: the time zone of each data source, the shift pattern, the production-day boundary, cross-midnight attribution, and the plant's definition of planned production time. After those answers comes an offset self-check, which is why the interview describes this group as "Asked, then tested." Time configuration is site-scoped, so a company with several plants is asked about it per site.